Halfway through a sprint, Mei adds a new feature to her logistics company's Zoom chat app. Calls that used to work still work, but the new one returns "Invalid access token, does not contain scopes".

A scope is a permission attached to an access token, and this message means the token lacks one that the call needs. The Zoom plugin, a partner-built Claude plugin in Anthropic's knowledge-work-plugins repository, lists three checks for this Team Chat API error in its OAuth troubleshooting guide:

1. Add the scope in the Zoom Marketplace.
2. Make sure the user re-authorizes after the scope change.
3. Confirm that Team Chat API calls are made with the user token.

Mei adds the scope, then has her test user go through authorization again, since the guide treats re-authorization as its own step. Last, she checks her code to confirm it sends the user token.